# Design note: an approval workflow that provisions Claude Tag bundles

**Goal.** When a request is approved, our workflow should give the team's Slack channel its tools with no manual setup. The Claude Tag API fits: it lets our systems create a bundle (the collection of what Claude needs), add credentials and allowed or blocked domains to it, and attach it to a channel. A secrets manager could later use the same API to rotate credentials. The API is in beta and requires a Claude Enterprise plan.

**Key ownership.** The workflow needs a key with the `read:claude_tag` and `write:claude_tag` scopes, and only the primary owner can create it, under Organization settings > API. The write scope reaches beyond what the workflow itself creates: it can change credentials and network access that people added in claude.ai. We limit who holds the key.

**Retries.** The create step must not retry automatically. Two bundles may carry the same name, so after a timeout or a `5xx` error the workflow pauses for a minute, lists the bundles, and only then decides whether to send the request again.

**What can be automated.** The API creates `bearer`, `basic`, `gcp_service_account_key` and `oauth2_jwt_bearer` credentials. Any other type, an OAuth sign-in for instance, is read-only through the API. The workflow can list those, but it hands the task to a person, who adds, changes or deletes them in claude.ai.

**What approvers weigh.** Claude never sees a credential's secret, since Agent Proxy adds it to requests for the listed hosts. Approvers should still assume that everyone who can work with Claude where the bundle applies can trigger its use, and issue secrets with only the access Claude needs.